Marketers looking to plan email campaigns, automations, audience segments and signup flows can find a set of 21 skills for that work in the Claude marketplace. Poptin published them together as a single plugin, and it is listed under the name Email Marketing Skills - Automations.app. All four planning areas come within the same plugin.